**Handling unknown union members without throwing**

Throwing on a union member it doesn't recognize is listed as a common mistake for code in the Anthropic SDK for TypeScript. Its CLAUDE.md asks for the known cases to be covered in a `switch`. Where overlooking a known member would cause a bug, the check happens at compile time: the last branch calls a function whose parameter type is `never`, which breaks the build if a known case is missing and has no effect when the code runs. That branch is `default: checkNever(value)`, using the helper from `src/internal/utils/values.ts`.